The Post-Meeting Summary Pipeline is an integration pattern in the partner-built Zoom plugin's AI Companion guide (anthropics/knowledge-work-plugins). It listens for Zoom's `meeting.ended` webhook and then waits for processing: the example delays 60000 ms, noting that processing time varies and that a webhook can replace the wait. Next, `getMeetingSummary` fetches the summary by meeting UUID from `GET /v2/meetings/{meetingUUID}/meeting_summary`, and the result is saved to a database and sent to participants.

```javascript
webhooks.on('meeting.ended', async (meeting) => {
  await delay(60000); // Processing time varies
  const summary = await getMeetingSummary(meeting.uuid);
  await saveSummaryToDatabase(summary);
  await sendSummaryToParticipants(meeting.participants, summary);
});
```